Having only loose ideas and no memo or other file to attach is still enough to make a presentation with Claude. Speak your points aloud with voice mode or dictation, or drop unpolished notes into the conversation. Have Claude draft an outline first and fix whatever is wrong in it. Once the outline is right, request the slides, and Claude Slides builds the deck.